The Binder Gauntlet back-tests page in Anthropic's `anthropics/life-sciences` repository names three developability issues that recur in panels of helical de novo binders. The first is a sequence with no Trp or Tyr. The second is labile Asn/Asp motifs located in the binding interface. The third is alanine-heavy stretches, which read as hydrophobic on sequence-based scales such as Kyte–Doolittle.